The finance assistant quickstart lives in `managed-agents/copilot-kit-ag-ui` in the anthropics/claude-quickstarts repository on GitHub. It is a chat app in which a Claude Managed Agent plays the role of a personal finance assistant. The work is divided between two parties: Anthropic hosts the agent loop and the container the agent works in, and CopilotKit renders the chat interface. Replies reach the user token by token as a stream.